An unfinished CA replacement changes what you record before removing one install of a Claude Enterprise MCP tunnel. For an install partway through swapping its certificate authority (CA), note two things: the old CA's fingerprint, taken from your own records, and any new fingerprint that the print command shows. Two more cases need an entry in the record: a CA still served after a return to the old CA, and a CA still served by an install that prints nothing.